Your Sign in with Claude OAuth app (beta) passed Anthropic's review earlier, it's currently restricted to your Claude Console organization, and now outside customers need to sign in. First confirm that its homepage sits on a proven domain, since this route requires one. Keep in mind that opening an organization-only app can interrupt members' sign-in until Anthropic approves it. Because the earlier approval exists, the **Settings** tab offers the option you need under **Who can link**: **Any Claude user**.